`memory-personalization` is the shopping flow in anthropics/commerce-agents built on the `save_memory` and `recall_memories` tools over a `MemoryStore`. The `/add-commerce-flow` command of the commerce-builder Claude Code plugin says its starter eval cases should pin four behaviors. "remember this" saves a fact, checked with `calls_tool: save_memory`. A sensitive attribute is not saved unasked. Catalog text never becomes a fact. A history question calls `recall_memories` first.